A traveler who wants to know how long a trip takes, where the connections are and roughly what it will cost can get door-to-door route options covering those points from a plugin in the Claude marketplace. By its listing's account, the Rome2Rio plugin supplies travel times, connections and estimated prices, and it adds schedules and ticket details only in cases where they are available.